Elena, in-house litigation counsel at a retailer, wants a picture of an entire dispute drawn from the company's own storage. She expects her team's reserve decisions to appear in the timeline and is surprised when they do not.

She is using `--matter` mode of the chronology skill in the litigation-legal plugin (Anthropic's anthropics/claude-for-legal repository), the default for in-house litigation counsel. This mode reads the case theory and key facts from the matter's `matter.md`. It pulls from whatever document-storage sources the `## Landscape` section of the plugin's CLAUDE.md declares, such as Google Drive, SharePoint, Gmail, iManage or a CLM. The output shows what happened across the dispute, tagged for advocacy use.

The omission is deliberate. The mode treats `history.md` as the running internal log of decisions, holds and reserve memos, and that log is intentionally kept out of the chronology.